Anthropic's Admin API gives code access to organization management work that would otherwise be done by hand in the Claude Console. It covers organization members and their roles, organization invites, workspaces and workspace members, and API keys. Teams commonly use it to automate onboarding and offboarding, to manage workspace access, and to audit API keys. Both Claude Console organizations and Claude Enterprise organizations can use it, although most of Anthropic's Admin API overview applies only to Claude Console organizations.